**New to project tags. Which API sets them and which one reports on them?**

Project tags classify a Claude Enterprise organization's usage and cost, and two APIs gained support for them on December 10, 2026.

The Admin API manages them. In beta, it lets you list your tag keys, add values to a tag key's list, and set tags on claude.ai projects from your own systems.

The Usage and Cost Analytics API reports on them. It can break down usage and cost by claude.ai project and by project tag. That breakdown launched in beta for Claude Enterprise organizations with access to project tags.

A typical order is to tag projects through the Admin API, then pull the breakdown by tag from the analytics API.